Mateo maintains the release pipeline for his logistics company's internal Plugins in a Claude Enterprise organization. The pipeline uploads each new build through the Plugins API and every upload succeeds, yet members have kept getting the same old build since a colleague rolled the Plugin back.

The rollback explains it. His colleague used the Update Plugin endpoint, `POST /v1/organizations/plugins/{plugin_id}`, which pins the served version, meaning the version that members receive. After pinning, later uploads through the Plugins API are stored, but they no longer change what is served. To release a new build, Mateo's pipeline calls Update Plugin with that build's version ID as `served_version_id`.

The pin has one exception that he should know: a version coming from claude.ai might still change what is served. The pin itself cannot currently be undone.